**Q: I assumed the email agent demo pushes only the changed fields to the browser tab that caused the change. Is that how state updates are designed?**

Both assumptions are off. In the UI State and Components Specification for the email agent demo (anthropics/claude-agent-sdk-demos), which is a design spec rather than a record of shipped code, the server broadcasts `ui_state_update` to all connected clients whenever a UI state instance is created or updated. UI state means persistent, structured data such as packages or tasks. The payload is not a diff: `data` carries the full state object.

```typescript
{
  type: 'ui_state_update',
  stateId: string,
  data: unknown // The full state object
}
```

The `stateId` identifies which state instance changed, for example `financial_dashboard`.